Each item in `input_examples`, the array of sample inputs that shows Claude how to call a tool in the Claude API, increases the prompt token count. An example holding a few flat values, such as `{"location": "San Francisco, CA", "unit": "fahrenheit"}`, adds about 100 tokens. An example containing nested objects adds about 200 tokens.